**What a Claude Enterprise MCP tunnel route exposes**

A route in a Claude Enterprise MCP tunnel exposes each path on its internal host and port. The exposure reaches Claude and also any process that can reach the tunnel's proxy. Take this route:

```yaml
docs: http://docs-mcp.example.corp:8080
```

Every path served on port 8080 of `docs-mcp.example.corp` becomes reachable through it, including paths other than the MCP server's own endpoint.